A game studio keeps one Claude Platform workspace per title. A developer writing character dialogue for a racing game wants a credential confined to that project, one that ends if he moves to another team or the game is shelved.

He can get this by scoping his Developer API key to one workspace. Personal keys (which act as a person) and service account keys (which act as a service account) are each scoped either to one workspace or to the organization. A key scoped to one workspace works only in that workspace. It also stops working in two further cases: when its owner loses access to the workspace, and when the workspace is archived.

In the Claude Console, he sets **Scope** to the racing game's workspace when creating the key. His requests can then leave out the `anthropic-workspace-id` header; if sent, it must name that same workspace.